The memory tool on Claude Platform is eligible for zero data retention (ZDR), with one condition: restrictions apply to Covered Models. Because of that condition, the tool's ZDR status is more limited than its availability, which extends to all models. The tool itself lets Claude store information in files across conversations, and that storage is client-side, in infrastructure where the developer controls data retention.